"Where do I note the judge we keep drawing, our new demand letter format, and the fact that clients and courts need different words for how serious something is?" asks a litigation partner who uses Anthropic's litigation-legal plugin from the claude-for-legal repository.

Each item has its own group in the plugin's practice profile. **Landscape** covers regular adversaries, friendly and unfriendly venues, judges to know and standing outside counsel (OC) relationships, so the judge goes there. **House style** covers brief style, declaration format, demand letter template, deposition outline structure and legal hold template, which takes care of the letter format. The **severity vocabulary map** records how severity labels translate across client, internal and court-facing outputs.

To update any of them, the partner runs `/litigation-legal:customize` and names the group or describes the change in ordinary words.